**Proxies, secure web gateways, and web filters as a cause of failed downloads**

A proxy, secure web gateway, or web filter between a device and `downloads.claude.ai` is the usual cause when Claude Desktop on third-party (3P) repeats the same download error for the VM workspace bundle or the Claude CLI binary on every attempt. This equipment can interfere in three ways. It can block the app's requests, it can cut off the transfer partway (the workspace bundle exceeds 1 GB), or it can send back its own page in place of the file. A less frequent cause is security software on the device that locks or quarantines the downloaded files.